# How to handle thin evidence in a `/claim-chart` chart

The `/claim-chart` skill, part of the `litigation-legal` plugin in Anthropic's claude-for-legal repository, maps the elements of a patent claim or civil cause of action to evidence. These steps cover the cells where the evidence runs short.

1. **Read the chart cell by cell.** The skill describes a claim chart or element chart as a specialized tabular review. It rests on the pattern of `corporate-legal:tabular-review`, in which citations attach at the cell level and verification state is tracked.

2. **Expect a marked cell where proof is absent.** Claude's instruction is that it does not extrapolate. When the evidence for an element isn't there, the cell reads `needs-evidence` or `gap`, and a guess is never written in its place. Patent charts collect such cells in a needs-evidence list, and civil charts collect them in a gap list.

3. **Carry `needs-discovery` cells into deposition planning.** According to the skill, a cell in this state often becomes a deposition topic, which is the link to `litigation-legal:deposition-prep`.

4. **Return to the chart after the deposition.** New testimony fills cells once the deposition is over.

5. **Send expert questions to experts.** Some open points call for source code review, a teardown, a technical expert or a damages expert. The skill treats all four as separate work products. The chart routes to that work, and the skill states that it does not substitute for expert analysis.